**`CLAUDE_CODE_TMPDIR` and `CLAUDE_CODE_DISABLE_BACKGROUND_TASKS`**

`CLAUDE_CODE_TMPDIR` is an environment variable that arrived in version 2.1.5 of Claude Code, Anthropic's agentic coding tool for the terminal. It overrides the temp directory used for internal temp files, which is useful in environments with custom temp directory requirements. `CLAUDE_CODE_DISABLE_BACKGROUND_TASKS` came one release earlier, in 2.1.4. That variable disables all background task functionality, including auto-backgrounding and the Ctrl+B shortcut.